**A 30-second minimum that protects MCP sign-ins in Claude Desktop**

A user's sign-in to a managed MCP server can end when Claude Desktop sends a refresh request, gets no answer in time, and the authorization server no longer accepts the earlier refresh token. This risk applies to authorization servers that rotate refresh tokens. The operator avoids it by keeping the previous refresh token valid for 30 seconds or more, a setting known as the grace period.